A set of sample "good" interactions is the part of a Claude API customer support prompt that guides replies by demonstration. Each sample is a written exchange between a customer and the assistant. Anthropic's recommendation sets a floor of 4–5 samples, added once the static company and product content is in place. The samples should be representative of the ideal customer interaction for the business. They are not limited to plain questions and answers, since elements such as guardrails and tool calls can appear in them too.